# Two kinds of evidence for the support-desk example

The single agent loop kit (anthropics/single-agent-loop-kit) ships a runnable support agent in `examples/support-desk`, with a before version in `app/` and an after version in `single_loop/`. Offline tests and real-model runs each vouch for different parts of it.

| | Offline tests | Real-model runs |
| --- | --- | --- |
| How to see them | Run the test command below | Read `examples/support-desk/example-run/` |
| Conditions | No API key needed | Two runs, one person, one model |
| Coverage | The scripts, the reference loop, and an offline run of both versions of the example | The audit, a twelve-task baseline and the returns fold, then a seventeen-task baseline and `diagnostics` called as a tool |

```bash
python3 -m unittest discover tests
```

The real runs were recorded as they came out. Each write-up discloses what was removed from it after the run and what that run did not show.

The two columns do not describe quite the same code, because the example changed after both real runs. Five changes to it were checked offline only:

1. Every task names the customer who is signed in.
2. The runner checks task ids.
3. A write by a subagent needs a write gate.
4. The router refuses any call it did not declare.
5. `single_loop/` checks who owns a record.

A reader studying the recorded baselines is therefore looking at runs made before those five changes were in place.